A Model Context Protocol (MCP) host that knows the address of a skill can read it directly, because a server following the Skills Extension exposes every file of the skill's directory as a resource. Skills here are Agent Skills: directories of workflow instructions built around a `SKILL.md` file. By convention the addresses use a dedicated URI scheme, `skill://`, as in `skill://acme/billing/refunds/SKILL.md`. This mapping comes from SEP-2640, created on 2026-04-23 and kept as a historical record, so the current MCP specification decides where the two differ.